**Q: Sub-agent calls spawned from my main Claude conversation get zero cache reads. I trimmed their tool list to keep them lean. Related?**

Directly. A fork is a side computation, such as summarization, compaction, or a sub-agent, made as a separate Claude API call. It can read the parent's prompt cache only by reusing the parent's exact prefix. Any difference in `system`, `tools`, or `model` misses that cache entirely, and a trimmed tool list is such a difference.

Copy all three verbatim and put the fork's own instructions at the end. In Python:

```python
fork_request = {
    "model": parent["model"],
    "tools": parent["tools"],
    "system": parent["system"],
    "messages": parent["messages"] + [
        {"role": "user", "content": "List the open action items so far."}
    ],
}
```

Picking a different model for the fork also misses, because caches are model-scoped.